**Causes of a codeless `400` in project tags**

A `400` with no error code from the Claude Admin API's project tags beta (header `ce-project-tags-2026-10-09`) has these possible causes:

* The body or a query parameter is malformed.
* The request breaks the limit on tag keys in a request or on tags on a project.
* An ID lacks the prefix that the endpoint expects, for example the ID in a classic project's URL.

The response won't say which through an error code, so check each one.